The reg-gap-analysis skill, part of the privacy-legal plugin in Anthropic's claude-for-legal repository, has a short form for regulations that don't reach the company. If the regulation covers the wrong jurisdiction, the company is below its threshold, or it targets a different sector, the whole gap analysis shrinks to one line: "Doesn't apply. Here's why: [reason]. No action needed." The bracketed slot is where Claude states the reason.